Server-side compaction, the Claude API's replacement of older turns with a summary written by Claude, exists in two forms: compaction on demand and compaction at a token threshold. Both are in beta, and each form has a beta header of its own, so the two do not share one. Anthropic's recommendation is on-demand compaction wherever it is available, because it covers more common use cases.